Soft freeze arrives 2.5 months before a Model Context Protocol (MCP) specification release under SEP-3398, accepted 2026-10-14. By that point every SEP included in the release must be Final with its changes merged. The merged work covers the specification text, applicable schema changes, the changelog entry, a completed reference implementation, and any conformance tests that SEP-2484 requires. Acceptance alone does not meet this cutoff.